**I checked signatures when we first installed the MCP tunnel stack. Argo CD handles upgrades now, so am I done with that?**

You aren't. Signature checks belong before every install and every upgrade of the Claude Enterprise MCP tunnel stack, and Argo CD won't perform them. Neither will Helm or Docker.

Anthropic's release workflow signs three artifacts: the Helm chart, the `tunnel-gateway` image (the proxy), and the `tunnel-client` image. Since none of those deployment tools looks at the signatures, an upgrade goes unchecked unless you verify it yourself. Use cosign 3 or later to check the signature and provenance of all three, and deploy the release only when each one passes.